`managed-agents` is a default Cargo feature of the Anthropic Rust SDK (the `anthropic` crate, public beta). It enables the Managed Agents methods of `client.beta()`: `agents`, `sessions`, `environments`, `deployments`, `deployment_runs`, `vaults`, `memory_stores`, `dreams` and `tunnels`. A project that calls none of them can switch the feature off, which lowers both the time and the memory that the build needs. The command below drops the defaults and then restores the other two, `rustls` and `log`:

```sh
cargo add anthropic --no-default-features --features rustls,log
```